**Briefing: keeping a catalyst calendar useful over time**

*Subject: maintenance practices in the `catalyst-calendar` skill, part of the equity-research plugin in Anthropic's anthropics/financial-services GitHub repository.*

The skill both builds and maintains a calendar of upcoming events that could move covered stocks. Several of its notes concern upkeep, and industry events show the practices clearly.

**What counts as an industry event.** The category covers major conferences, trade shows and expos, regulatory comment periods or rulings, and industry data releases such as monthly sales or traffic. For a conference, the calendar captures the dates and the companies that are presenting.

**Attendance lists.** The skill calls conference attendance lists valuable and poses the question to ask of them: "which companies are presenting and which are conspicuously absent?"

**Recurring items.** Some catalysts repeat, and monthly industry data is the example given. The instruction for these is to build a template and auto-populate it.

**Color.** Events are color-coded by impact level. Red marks high impact, yellow marks moderate impact and green marks routine events.

**The archive.** Once a catalyst has passed, it is archived with its actual outcome. According to the skill, this record builds pattern recognition over time.

**Where the work lands.** The calendar is delivered as an Excel workbook with a calendar view and sortable columns. A weekly preview accompanies it as an email or note in markdown. Integration with Google Calendar is available as an optional output.